**Worked example: inputs and outputs in Claude for small business**

Consider a hypothetical owner who sells through a Shopify store, takes payments with Stripe and also quotes for on-site jobs. Three workflows in Anthropic's Claude for small business apply to this business.

**Winning a job.** After a site visit, the owner sends Claude a voice memo and photos. Claude returns a proposal laid out in the owner's own format, with pricing drawn from the last three deals. Once the owner approves it, the proposal is ready for signature.

**Promoting the store.** The marketing workflow can assemble a two-week posting calendar. It uses product shots from the store and includes written captions, and everything is submitted for the owner's approval.

**Closing the month.** Claude can check the books against Stripe and Shopify, flagging anything odd. It can then explain the month in plain English, and the owner can pass that explanation to an accountant.

**What real customers report.** Testimonials on Anthropic's Claude for small business page describe other kinds of work, and the figures are the customers' own claims:

- One said, "We got about $180,000 back in shipping overcharges."
- Another said of Cowork, "It's saving me over 21 hours a week."
- A user of Claude Code said something that used to take 120 hours now takes five minutes.
- One customer said, "Dashboards that would take weeks or months, we can now build in a day or two."
- A Chief of Minds testimonial said work that took its team two days is now turned around in hours, at the same quality its partners expect.